Permanent deletion is the one power that the infrastructure lead of a plant-identification app wants mapped exactly. The app calls Claude, the retained data sits in the company's own Amazon S3 bucket, and she is tracing what can remove versions under `media/` for good.

In the Enterprise Frontier Safeguards (EFS) CloudFormation template for a customer-held bucket, Anthropic's media purge works through the media erasure role, `anthropic-efs-${RoleDigest}-media-erasure`. RoleDigest is the stack's 20-character naming value. The role's policy has two statements. `ListMediaVersions` allows `s3:ListBucketVersions` for the prefixes `media/*` and `safeguards-data/media/*`. The second allows the delete:

```yaml
- Sid: HardDeleteMediaVersions
  Effect: Allow
  Action: s3:DeleteObjectVersion
  Resource:
    - Fn::Sub: "${RetentionBucket.Arn}/media/*"
    - Fn::Sub: "${RetentionBucket.Arn}/safeguards-data/media/*"
```

Listing and permanently deleting versions in those two folders is all that the role does. It has no grant to read or write objects and none for any other folder.